**Q: I turned off a webhook endpoint myself, and Terraform shows `disabled_reason` as an empty string for it. I take it that field is only filled in when Anthropic does the disabling?**

Yes, that's how it works. In the `anthropic_beta_organization_webhooks` data source of the Anthropic Terraform provider (`anthropics/anthropic`, in public beta), each entry in `items` has a read-only String called `disabled_reason`. It says why Anthropic disabled the webhook endpoint automatically.

The value is an empty string in two cases: when the endpoint is enabled, and when you disabled it yourself. An empty `disabled_reason` therefore doesn't tell you whether deliveries are being sent. For that, read the entry's `state` attribute, which is either "disabled" or "enabled".